# How to Keep Brand Voice Guidelines for Future Sessions

Tribe AI's Brand Voice plugin for Claude Cowork saves the output of `/brand-voice:generate-guidelines` to a file so that it survives past one conversation. These steps make sure the file is written.

**1. Select a working folder before running the command.** Checking for a working folder is the command's mandatory first step, ahead of reading any source or processing any argument. With no folder selected, Claude is instructed to stop and show this warning:

> "You don't have a working folder selected. Without one, I can't save guidelines to a file — they'll only exist in this conversation and won't persist to future sessions. Please select a working folder and re-run this command. If you'd like to proceed anyway, let me know."

Claude must then wait for your confirmation before it continues.

**2. Run the command and let it finish.** Saving is the last of its generation steps. The guidelines go to this path inside your working folder:

```
.claude/brand-voice-guidelines.md
```

If a guidelines file is already there, it is archived before the new one is written.

**3. Look for the file in your working folder.** The command forbids saving to a path relative to the agent's current working directory. In Cowork the agent runs from a plugin cache directory, which is not your project.

**4. Use the guidelines later.** Because they are stored locally, the plugin's `/brand-voice:enforce-voice` command can find them automatically in future sessions.